A photo-captioning service gives news agencies an upload button and no prompt box. Its founder wants to email application links to every agency this afternoon, reasoning that the paperwork with Anthropic was finished when the company accepted the zero data retention (ZDR) terms last year.

Two things come first on Claude Platform when customers apply to Anthropic for Enterprise Frontier Safeguards (EFS). The platform accepts the EFS terms while setting up its organization, and an earlier acceptance of the ZDR terms doesn't remove that requirement. In addition, if the product is a non-promptable offering, the platform checks which customers it can serve with EFS before any link is sent. The founder should confirm whether the captioning service falls in that category and, if it does, run the check before writing the emails.